Pinning an inference geography on an agent in Managed Agents is listed as available on two platforms: the Claude API and Claude Platform on AWS. Setting a geography on Messages API requests is listed on three, because Claude Models on Google Cloud (Anthropic managed) joins those two. That Google Cloud offering therefore has a data residency (`inference_geo`) entry only for the Messages API and none for Managed Agents.